The `Tools` list of a Claude Managed Agents agent can hold the built-in agent toolset and an MCP toolset together. In the Go SDK each element is an `anthropic.BetaAgentNewParamsToolUnion` with one variant set: `OfAgentToolset20260401` for the built-in tools, `OfMCPToolset` for the tools of a declared MCP server. Both go to `client.Beta.Agents.New` in a single slice.

```go
Tools: []anthropic.BetaAgentNewParamsToolUnion{
    {
        OfAgentToolset20260401: &anthropic.BetaManagedAgentsAgentToolset20260401Params{
            Configs: []anthropic.BetaManagedAgentsAgentToolConfigParamsUnion{
                {OfWebFetch: &anthropic.BetaManagedAgentsWebFetchToolConfigParams{Enabled: anthropic.Bool(false)}},
            },
        },
    },
    {
        OfMCPToolset: &anthropic.BetaManagedAgentsMCPToolsetParams{
            MCPServerName: "github",
        },
    },
},
```